Supported models, beta headers and a trigger config make up the setup checklist for one advanced Claude API feature. The model has to be among those supported, the beta headers are part of the setup, and the trigger config deals with how the feature is triggered. Streaming remains possible alongside it. The feature that this checklist describes is Compaction.